Diego administers Claude Desktop on third-party (3P) for a software company. Its OpenTelemetry collector demands a credential, and he would rather not write a script and distribute it to every laptop just to produce a header.

The `otlpAuthMode` key covers this case. With it set to `inference-credential`, the app sends the user's own inference bearer token to the collector as the credential for the telemetry export:

```json
{
  "otlpAuthMode": "inference-credential"
}
```

One condition decides whether he should use it. This mode suits only a collector that his organization operates itself. Diego's company runs its own, so it fits. If the collector were operated by someone else, the other credential key is `otlpHeadersHelper`, which is set to the full path of a script on the device that prints the headers as a JSON object.